**Testing a new Claude skill**

A skill test starts with describing to Claude a task that the newly created skill, your workflow playbook, should address. Check two things. First, see whether Claude recognized the situation: open the steps Claude took and look for one that loads the skill. Second, see whether the outcome is what you expected. If something is off, ask Claude to update the skill with your changes, and repeat until it works effectively.